Henrik is porting a C parser where one function returns NULL both when memory runs out and when the input is malformed. A single error type in the new language looks like the neat translation.

The error-recovery rule in the Claude Code Migration Kit's `templates/RULEBOOK.md` forbids that merge. Allocation-failure returns and structural-error returns often share one sentinel in the original code (NULL, None, -1), but they must not share one target construct. An allocation failure aborts the operation. A structural error records the error and returns whatever partial result the original returned. To keep the two apart, every guard row in the inventory, the per-site table of decisions modeled on `templates/inventory.tsv`, records its kind as `allocation-guard` or `precondition-guard`. Henrik looks up each NULL return's row and translates it according to its recorded kind.